**Q: Is there a ready-made prompt for getting less bland UIs out of Claude Opus 4.5 or Claude Opus 4.6?**

Yes. Anthropic's prompting best practices guide includes a system prompt snippet enclosed in `<frontend_aesthetics>` tags. It begins by naming the failure to the model directly and then states the goal:

```text
<frontend_aesthetics>
You tend to converge toward generic, "on distribution" outputs. In frontend design, this
creates what users call the "AI slop" aesthetic. Avoid this: make creative, distinctive
frontends that surprise and delight.
```

That excerpt is only the opening. The snippet continues with direction in four areas, labeled Typography, Color & Theme, Motion, and Backgrounds. After those come a list of generic looks to avoid and a push toward unexpected choices, and then the closing `</frontend_aesthetics>` tag. Put the whole snippet in your system prompt when you want more distinctive designs.